# Worked example: releasing a plugin, then rolling it back

An administrator runs Claude Desktop on 3P on macOS devices that can't reach a git server or an HTTPS file host. She therefore deploys plugins through the system-wide organization plugins directory, `/Library/Application Support/Claude/org-plugins/`.

**First release.** She copies in a folder named `code-reviewer`. Because every user must have the plugin, its manifest, `.claude-plugin/plugin.json`, marks it as required:

```json
{
  "name": "code-reviewer",
  "version": "1.0.0",
  "description": "Internal code review assistant",
  "installationPreference": "required"
}
```

The folder also contains `version.json`, the file whose version string triggers updates:

```json
{"version": "1.0.0"}
```

**Update.** Later she improves one of the plugin's slash commands. A rollout has two parts, so she pushes the updated files and also changes the string in `version.json`:

```json
{"version": "1.1.0"}
```

Users pick up the new files the next time they launch Claude Desktop.

**Rollback.** The revised command turns out to have a mistake. She restores the earlier files and returns `version.json` to its first value:

```json
{"version": "1.0.0"}
```

Moving from `1.1.0` down to `1.0.0` works. Claude Desktop delivers a changed directory plugin at the next launch even if the version is lower than before, so she has no need to label the old files with a higher number such as `1.1.1`.